An engineer's coding agent piles up tool calls and results for long stretches without a fresh user question, so a tidy break between exchanges is hard to find. He still wants to condense the old work, keep the latest steps word for word, and keep their thinking blocks valid.

Claude's keep-tail compaction (Messages API beta, header `compact-2026-09-04`) summarizes the messages before a chosen cut and leaves the later ones verbatim. If thinking blocks are sent back on a model with preserved thinking, a condition for kept thinking restricts the cut's position. The end of a request he already made is a position that meets it.

He takes exactly that earlier request's `messages` and sends them with `"compaction": { "type": "summarize" }`. Everything the history has gained since that request is kept unchanged and follows the returned block. The remaining conditions for kept thinking continue to apply.